A deal decided on pricing did not necessarily go to the lowest price. The buyer may have chosen a vendor because its model, say usage-based instead of per-seat or the reverse, suited them better. Anthropic's product-management plugin captures this in its competitive-brief skill under the win/loss pattern it calls pricing structure, described there as "Not always cheaper."